`MessageAccumulator` removes the need to join deltas by hand in the Anthropic PHP SDK. Deltas are the partial pieces of content that arrive in a streamed Claude API response. Given the stream's events, the accumulator builds the complete message, which includes the stop reason, the usage and the parsed tool input. One caution applies: tool input that was not valid JSON comes back empty, so it should be validated before any tool is run.